**Reference: the seven tools in the MT Newswires plugin**

The Claude marketplace includes a plugin from MT Newswires, a company that calls itself a trusted real-time global financial news provider. Its listing offers seven tools, identified by these exact names:

```
fetch_news_by_security
fetch_news_batch
search_news
search_news_by_metacode
list_metacodes
format_news
onboarding
```

Grouping the names by their first word makes the set easier to remember:

| First word | Tools | Count |
|---|---|---|
| fetch | `fetch_news_by_security`, `fetch_news_batch` | 2 |
| search | `search_news`, `search_news_by_metacode` | 2 |
| list | `list_metacodes` | 1 |
| format | `format_news` | 1 |
| onboarding | `onboarding` | 1 |

Five of the seven names contain the word "news." The two that do not are `list_metacodes` and `onboarding`. The term "metacode" occurs in two names, in the singular in `search_news_by_metacode` and in the plural in `list_metacodes`.

The tools are listed beneath MT Newswires' description of its MCP server, the server through which its news is delivered. In that description, the company says that the news is structured and machine-readable and that it integrates into AI, trading and analytics systems. MT Newswires presents the result as scalable, event-driven intelligence drawn from its global newsroom.